**`api_request` events in Claude Code's OpenTelemetry data**

`api_request` is an event in Claude Code's OpenTelemetry data, and Claude Desktop v19.39161.1 (2026-12-17) changed it on third-party (3P) deployments so that each try had its own event. Getting the total for one request therefore meant adding up the events. The same change made the data count every billed reply, including replies that were stopped or retried. Totals could consequently rise without any increase in use.